Two execution options exist for an agent's tools in Claude Managed Agents. The first is the sandboxed container, which Anthropic provisions for each session, a session being one run of the agent. The second is the `self_hosted` environment, under which the tools execute on a worker that belongs to the developer. The choice is made through the environment, the config that describes the sandbox, and not through the agent config that lists the tools.